**`url_sources` on `web_fetch_20250910`**

`url_sources` is an optional object on the web fetch tool `web_fetch_20250910` in the Claude API beta Messages endpoint. It decides which sources contribute to the set of URLs the tool may fetch. The object has three optional keys: `client_tool_results`, `server_tool_results` and `user_input`. When `url_sources` is omitted, every source contributes.

```json
{
  "type": "web_fetch_20250910",
  "name": "web_fetch",
  "url_sources": {
    "client_tool_results": {"type": "none"},
    "server_tool_results": {"type": "all"},
    "user_input": {"type": "all"}
  }
}
```